**Which console issues API keys when you run Claude Platform on AWS?**

The AWS Console. Claude Platform on AWS uses keys of its own, and you create them on the AWS side.

The distinction matters because two consoles are involved. Developer API keys, which come as personal keys, service account keys, and legacy workspace keys, are created on the API keys page of the Claude Console at `platform.claude.com/keys/api-keys`. That page isn't where a Claude Platform on AWS key comes from. If your project runs on Claude Platform on AWS, create the key in the AWS Console and send it using the API key authentication method for Claude Platform on AWS.